**I type `@Claude` in Slack and nothing named Claude comes up in the suggestions. Am I doing it wrong?**

Probably not. When Claude Tag, which is Claude in Slack, is available, typing `@Claude` shows an entry named **Claude** with an **APP** badge next to it. If you don't see that entry, the Claude app isn't installed in your Slack workspace. The person to contact is your Slack admin, who needs to install it. Keep this symptom separate from a similar one: if the mention does send but Claude never replies, the fix is different, and your Claude organization admin has to enable Claude Tag for that channel.